A contributor who wants to send Anthropic, PBC material created by someone else for the k12-teacher-skills project has a defined route. The material is submitted apart from the contributor's own original Contributions and carries the conspicuous label "Submitted on behalf of a third-party: [named here]". With it come complete details of where it originated and of any license or other restriction the contributor personally knows about, such as related patents, trademarks, and license agreements. These requirements make up Section 7 (Third-Party Work) of the project's Individual Contributor License Agreement v2.2.